**Who sets `aud` on the GitHub Actions token? I assumed it was fixed somewhere in repo settings.**

Your workflow picks it at the moment it requests the token. With curl, append the audience as a query parameter, giving `"$ACTIONS_ID_TOKEN_REQUEST_URL&audience=https://api.anthropic.com"`. In `actions/github-script`, pass it as the argument:

```javascript
const token = await core.getIDToken('https://api.anthropic.com');
```

The value you request lands in the token's `aud` (audience) claim. For Workload Identity Federation with the Claude API, the federation rule, which decides which workflow runs can authenticate, can match on it. A typical rule for GitHub Actions includes this in its `match` object:

```json
{ "audience": "https://api.anthropic.com" }
```

Request the same string that your rule lists.